**Cancelling a pending wakeup with Esc in Claude Code**

A user who wants to stop a wakeup that is still pending in Claude Code gained a key for it on April 17, 2026: Esc. The same release, version 2.1.113, gave wakeups a clearer label, so they showed up as "Claude resuming /loop wakeup". Both improvements belonged to the `/loop` slash command.